**Listing organization cost items from Rust**

A Rust program that needs `BetaAnalyticsCostItem` records for its organization gets them from the endpoint `GET /v1/organizations/analytics/cost`. In anthropic-sdk-rust, Anthropic's Rust SDK, the method for that endpoint sits in the beta namespace: `client.beta().organization().analytics().cost().list(CostListParams)`. The items arrive wrapped in a page, so awaiting the request produces `Page<BetaAnalyticsCostItem>` rather than a single item.

```rust
// cost_params is a CostListParams
// GET /v1/organizations/analytics/cost
let page = client.beta().organization().analytics().cost().list(cost_params).await;
```